Rasa maintains a Model Context Protocol (MCP) server for a warehouse inventory system. A nightly restocking job calls it with nobody logged in. Her first draft inspects the job's token once, when the connection opens, and trusts everything that follows.

The job fits the MCP OAuth Client Credentials extension (`io.modelcontextprotocol/oauth-client-credentials`), in which an automated client gets an access token from an authorization server using its own application credentials and sends it as `Authorization: Bearer <access_token>`. Her draft falls short of what the extension demands. To accept client credentials tokens, an MCP server must validate the access token and its audience on each request, so a single check at connection time is not enough. Rasa moves the token and audience validation into the path that every incoming request takes. The server must also confirm that the token carries the scopes required for the requested operation.